# How to attach a file or a link to an Asana task with curl

The asana-api skill in Anthropic's claude-tag-plugins repository documents `POST /attachments`, the Asana REST API endpoint for attachments. File uploads use `multipart/form-data`, not JSON. The skill's `asana` helper sets a JSON content type, so its reference says to call `curl` directly.

**1. Send the file on stdin.** `TASK_GID` stands for the task's `gid`, Asana's string identifier, and the runtime injects the value of `ASANA_TOKEN`.

```bash
curl https://app.asana.com/api/1.0/attachments \
  -H "Authorization: Bearer ${ASANA_TOKEN}" \
  -H "Accept: application/json" \
  -F "parent=TASK_GID" \
  -F "file=@-;filename=report.pdf;type=application/pdf" < /path/to/file
```

**2. Type a plain name and a type yourself.** When you are unsure of the type, use `application/octet-stream`. Never write `file=@NAME`, and never put the original name in `filename=`. The reason is that curl reads `,`, `;` and `"` inside a name as more files and options.

**3. Put the path in a variable when someone else named the file.** Get the path into `$f` with `find DIR -type f`, which skips symlinks, and redirect with `< "$f"` in place of the literal path. The `filename=` value is still a plain name that you typed.

**4. Use different fields for an external link.** To attach a link instead of a file, send the same endpoint four `--form-string` fields: `resource_subtype=external`, `parent`, `url` and `name`.

Afterwards, `GET /tasks/{task_gid}/attachments` lists the task's attachments with `name`, `download_url`, `view_url` and `host`.